How do you pick between models when the output is a slide and "good" is a matter of taste? A machine learning engineer facing that question can look at how Mutiny, a startup whose agents build branded sales assets, chose its model for creative output. Mutiny built a two-part internal benchmark to quantify design taste. The first part measured tool-call accuracy. The second part, which was the more important one, was a creative evaluation with a separate model as judge. "We take screenshots of the output and provide those to a different LLM to judge how well the user's original intent was captured and whether the output embodied the brand," explained Nikhil Mathew, Mutiny's Co-founder and CTO. The judge therefore assessed the rendered design against both the request and the brand.